A response from the Claude Messages API carries no sign of whether the server kept that turn for later, and the answer surfaces only on the following continue request. An application therefore needs its own record of all messages, along with code written from day one that can resend the complete conversation as a new create request. This rule, that the application is the authoritative holder of the conversation, governs the beta message threads feature.